**Adjusting reasoning depth for different jobs**

One application may want light reasoning for routing emails and deeper reasoning for debugging code. With Claude 4.6 or a later model, the Claude API control that sets this depth is called effort. It does not stand alone: the request should use adaptive thinking, which is what developers move to when leaving extended thinking behind. So a team migrating from an earlier Claude generation replaces extended thinking with adaptive thinking and tunes how much thought each job gets through effort.